**The nine members that take `RefTarget`**

`RefTarget` identifies an element in Claude's browser use tool (`browser_toolset_20260801`) by setting `type` to `"ref"` and putting an element reference in `ref`. That reference has to be one that `read_page` or `find` returned.

```json
{"type": "ref", "ref": "ref_2"}
```

Nine member tools accept the shape: `left_click`, `right_click`, `middle_click`, `double_click`, `triple_click`, `hover`, `scroll_to`, `form_input` and `file_upload`. For the final three it is the only option, since they have no coordinate form.